**Who approves an MCP Working Group, and how long it takes**

Seventy-two hours is the voting period for a proposed Model Context Protocol (MCP) Working Group, and a positive majority of members across that window creates the group. Two checks remain: core and lead maintainers hold a veto, and the approval may be undone at any point, such as when further input arrives. A community moderator reviews the proposal and calls for the vote, which takes place in a private Discord channel named #community-moderators. This process is defined in SEP-1302, a Final proposal dated 2025-08-05 that excludes later changes.